**Q: Is it true that having `sec-default` active adds work to every tool call in Claude Code?**

Yes, with one exception. The engine raises the `tool.check` event only when some loaded plugin hooks it. Because `sec-default` hooks it, every tool call runs the `tool.check` chain of hooks wherever the mod is seated; before, only a session with such a plugin did. The exception sits behind a rollout flag: a `tool.check` on which only the built-in copy's hook could run skips the chain if the check succeeds and no `user`-tier module (the tier where a person's installed plugins sit) is loaded. If the check fails, the chain runs and the plugin's `.catch` sees the failure, unless that copy was unloaded or replaced meanwhile, in which case the failure escapes.